A paralegal at a publishing house has long reviewed US offer letters and now has one for an editor in Dublin. Her habit is to look first for the clause allowing either side to terminate without cause or notice, known as at-will language. The hiring-review skill of Anthropic's employment-legal plugin (repository anthropics/claude-for-legal) tells Claude to check for that language only if the jurisdiction is the US, since the skill says the concept does not exist elsewhere.

For a non-US letter such as this one, Claude is told to check four other things: the notice period and whether it meets the statutory minimum, the written-statement particulars that the jurisdiction requires, the probation period terms and whether they comply with local rules, and any jurisdiction-specific mandatory clauses. Problems with the letter go under "Offer letter" in the review.